**Sandbox values file: the two keys for file copying**

The sandbox values file of each environment holds two keys that matter for file copying in self-hosted Claude Managed Agents on Kubernetes. Setting `sandbox.files.enabled` to `true` turns on copying of files in and out of sandboxes for the preview Files API. `sandbox.workspace.size` must be large enough for three things together: a session's attached files, its outputs, and its working directory. Rebuild every sandbox image from your release's archive first, because new pods with an earlier image can't run any session.